Usage from a deactivated Claude for Government organization, or from a period before cross-organization reporting was enabled, can still be pulled through the Analytics API. Two conditions apply: the **Tenant usage keys** setting must currently be on for the tenant, and the organization must not be excluded by its own **Config** settings. Under those conditions, any organization in the tenant, active or not, is readable with a tenant usage key, which is in beta.